**Quick one: curl for creating a user profile on api.anthropic.com? Not sure where the key goes.**

On the direct Claude API, the beta Create User Profile endpoint takes your API key as a bearer token in the `Authorization` header:

```bash
curl https://api.anthropic.com/v1/user_profiles \
    -H 'Content-Type: application/json' \
    -H 'anthropic-version: 2026-10-21' \
    -H "Authorization: Bearer $ANTHROPIC_API_KEY" \
    -d '{
          "external_user_details": {
            "country": "US",
            "reference_id": "user_12345"
          },
          "metadata": {},
          "name": "Example User"
        }'
```

Keep double quotes around the `Authorization` header so that the shell expands `$ANTHROPIC_API_KEY`. The call registers one of your end customers and returns the profile ID to send on requests made for them. Claude Platform on AWS and Google Cloud (Anthropic managed) use different URLs and different credentials.